**Raw Screen Share Data in the Zoom Meeting SDK for Windows**

Anthropic's knowledge-work-plugins repository on GitHub includes a partner-built Zoom plugin, a Claude plugin for planning, building and debugging Zoom integrations. One of its Windows examples covers screen share raw data capture. According to that example, the Zoom Meeting SDK lets an application receive raw screen share data, delivered as YUV420 frames, from participants who are sharing their screen.

The capture rests on two cooperating objects. The first is the renderer, of type `IZoomSDKRenderer`, which the application obtains by calling `createRenderer()`. A renderer is attached to one participant's share with `subscribe(userId, RAW_DATA_TYPE_SHARE)` and is detached with `unSubscribe()`. The second is the renderer delegate, an object that the application writes itself and whose methods are called as events occur.

Raw video capture uses the same pairing of `IZoomSDKRenderer` and `IZoomSDKRendererDelegate`. What separates the two is the data type given at subscription: video capture subscribes to `RAW_DATA_TYPE_VIDEO`, and share capture subscribes to `RAW_DATA_TYPE_SHARE`.

Writing the delegate is Step 1 of the example. The class, called `ZoomSDKShareRendererDelegate` there, inherits from `ZOOMSDK::IZoomSDKRendererDelegate` and overrides three methods:

```cpp
class ZoomSDKShareRendererDelegate : public ZOOMSDK::IZoomSDKRendererDelegate {
public:
    virtual void onRawDataFrameReceived(ZOOMSDK::YUVRawDataI420* data) override;
    virtual void onRawDataStatusChanged(ZOOMSDK::RawDataStatus status) override;
    virtual void onRendererBeDestroyed() override;
};
```

The delegate is handed to the SDK when the renderer is created, as in `createRenderer(&g_shareRenderer, g_shareDelegate)`, where the first argument receives the new renderer and the second points to the application's delegate.